The gcloud CLI command `gcloud kms keys update` puts the organization label on a Google Cloud KMS key that you already have, so that the key can pass verification as a customer-managed encryption key (CMEK) for Claude:

```bash
gcloud kms keys update <your-key-name> \
  --project=<your-project-id> \
  --location=<region> \
  --keyring=<your-keyring-name> \
  --update-labels=anthropic-org-<ORGANIZATION_UUID>=true
```

Replace `<ORGANIZATION_UUID>` with your Anthropic organization ID in lowercase. Any labels that were on the key beforehand stay there after the command runs.